Before approving a new tool for his team, a mobile tech lead asks two questions. How does it sign in to the account that handles their in-app purchases, and which parts of that account can it reach once connected?

For the RevenueCat plugin for Claude Code, the connection goes to the RevenueCat MCP server, and authorization happens via OAuth. The plugin's marketplace listing says this gives full control over six kinds of objects: projects, apps, products, entitlements, offerings, and webhooks. According to the listing, developers can work with all of them without leaving their development workflow, so his engineers can stay in Claude Code while they manage the RevenueCat backend.